**`error.details.error_code` in List Bundle Credentials**

`error.details.error_code` is the location in the response body that holds the specific error code when List Bundle Credentials returns one of its named errors. List Bundle Credentials is the beta Claude API endpoint that lists the credentials of a Claude Tag Bundle. A code such as `api_key_scope_missing`, which accompanies HTTP status 403, is the value of that nested field: `error_code`, inside `details`, inside `error`.